**Q: I keep seeing "Webex for Claude" mentioned. What is it, exactly?**

Webex for Claude is a listing in the Claude marketplace for an integration called the Webex Suite MCP. According to the listing, it gives a user secure access to their Webex meetings, messages and Vidcast content directly inside Claude. Those three areas make up its scope. Meetings covers things like schedules, summaries, recordings and transcripts. Messaging covers Webex spaces, messages and files. Vidcast covers videos, including their transcripts and highlights. The listing's one-line summary reads: "Access your Webex meetings, messaging, and Vidcast content securely in Claude." The page offers an "Add to Claude" link.